**After I added an allow rule for a specific host to our Claude Tag Bundle, POST requests to it stopped working. They were fine before. What happened?**

This matches the default behavior of a Bundle Domain, the allow or block rule you create with the beta endpoint `POST /v1/organizations/claude_tag/bundles/{bundle_id}/domains`. Allowing a named host covers only three HTTP methods by default: `GET`, `HEAD` and `OPTIONS`. The allow rule also stops other methods that only the environment allowed. If your `POST` requests were getting through solely because the environment permitted them, adding the allow rule for that named host cut them off, since `POST` is not among the three defaults.